The Claude in Chrome side panel runs as a Claude Cowork session. Enterprise plans add a condition: an owner has to enable two things, Claude in Chrome and Cowork in the cloud, before the side panel works this way. Until the owner has done so, Enterprise users get the classic experience in the side panel. The difference is visible in "Manually approve" mode, where the classic panel proposes a plan first and the Cowork panel does not.